# Questions and answers: On-Call Kit and the INC-2045 fixture

**What is the On-Call Kit?**
It is Anthropic's `anthropics/oncall-kit` repository, the kit behind a blog post on building a CI on-call with Claude. It holds playbooks, templates and a guided setup that drafts those playbooks from a team's own incident history, including alert threads. Its loop has Claude investigate an alert, a human decide, and Claude watch the fix land and write down what was learned.

**Is INC-2045 a real Anthropic incident?**
No. The file `test-fixtures/corpus/threads/INC-2045.md` labels itself "FICTIONAL — test fixture". It is an invented incident thread dated 2026-06-03.

**What happens in the thread?**
An alert named `cert-expiry` fires at 08:31, and a fictional responder called Dan Kovac takes it. He traces it to a certificate expiry warning on an internal CI dashboard, rotates the certificate, and resolves the incident at the +18m mark once metrics return to baseline.

**How does the responder reach the diagnosis?**
He first asks whether the alert is "one of our usual four", meaning the incident patterns his team commonly sees. None of them matches, so he says he is "going first-principles". INC-2045 therefore depicts an incident that is diagnosed without a known pattern to follow, and Kovac notes a second time that it "didn't match our usual patterns."

**Does the kit depend on particular monitoring tools?**
It does not. A skill in the kit is a markdown instruction file that tells Claude how to do one job, and no skill names a vendor. Skills refer to capabilities such as the metrics source or the pager, and a generated file, `STACK.md`, maps each capability to the tool a channel has connected.